Someone who already knows the Messages API can reuse nearly all of a request when writing cURL for Google's managed Claude offering on Agent Platform. Two edits matter most. The model moves to the endpoint URL and disappears from the JSON, and the version leaves the headers for a body field set to `2026-10-21` or `vertex-2023-10-16`. On Claude Models on Google Cloud (Google managed), that field is `anthropic_version`.

```json
{
  "anthropic_version": "2026-10-21",
  "max_tokens": 1024,
  "messages": [{"role": "user", "content": "Hey Claude!"}]
}
```